Getting Claude.ai to draft clinical trial protocols with the sample skill follows a download, review and upload sequence, whether the person is an individual user or the owner of a Team or Enterprise organization. The review and any edits happen before the upload, so the skill matches the intended workflow. The file to fetch for the Clinical Trial Protocol Draft Generation skill is the ZIP named `clinical-trial-protocol-skill`.